**How should I tell "we don't have this feature" apart from "try later" on the Compliance API local session endpoints?**

Look at the status and message. A 404 with the message `Local sessions are not available.` from the list, retrieve, or messages endpoint under `/v1/compliance/apps/sessions/local` means local sessions (those run on Claude Enterprise users' machines) are not available to your parent organization. A 503 means session listings or captured content are temporarily unavailable.

A third case produces confusion without either signal: a brand-new session that isn't in the results yet. New sessions and messages appear after a short processing delay, typically within minutes, so absence right after a session starts does not show that it went uncaptured.